Devon Yeo, a sales rep, heard that the admin had disconnected the team's Slack workspace from Claude. Yet a private message to Claude a moment later still got an answer. Soon afterward, the private chat stopped working too.

Both things are expected with Claude Tag, the Claude integration in Slack. One-to-one direct messages from a member who has connected a Claude account run on that member's own account, so they survive the disconnect at first. Disconnecting also starts a background deletion of the workspace's Claude data, and that deletion removes the link between each member's Slack and Claude accounts. Once Devon's link was gone, the direct messages ended.

To get them back, Devon reconnects their Claude account. That works as long as the Claude app remains installed in the Slack workspace.